Priya, a structural biologist, wants to launch an overnight alignment job on her lab's Linux server and see its progress during her train ride home, without carrying a laptop.

Claude Science, which now runs inside Claude, supports this through the Claude mobile app. She starts the long job in a chat on a machine she has connected. Later she opens that same chat on her phone and asks Claude how the job is going. The app may ask her to confirm it's her or to sign in again.

What has to stay running depends on the connection type. With remote control, the server must remain connected, so on Linux she answers yes when setup asks to keep it running. If she had connected over SSH instead, her own computer would need to stay awake with the Claude desktop app open.